**Plan mode in Claude Code**

Plan mode is a Claude Code permission mode for exploring before doing. In it, Claude reads files and runs shell commands to explore the project, without editing the user's source files. It then compiles a plan of action before starting any work. Plan mode sits alongside Manual, Accept edits and Auto mode as one of Claude Code's permission modes.